**Q: I heard there's an analytics company whose product is almost entirely written with Claude Code. Is that right, and who is it?**

That matches what Omni says about itself. In the description of its Code with Claude session, Omni states that 99% of its platform's code was written using Claude Code, Anthropic's coding tool. Omni also says it built the best agentic harness for analytics, a harness being the surrounding system in which a model works as an agent, and that this harness is tailored for Claude models and powered by them. Claude thus has two roles at Omni: Claude models run the analytics harness, and Claude Code was used to write nearly all of the platform's code. The 99% figure and the word "best" are both Omni's own claims.